**Q: Docker commands for verifying computer-use-demo?**

The `verify` skill in the computer-use-demo directory of Anthropic's claude-quickstarts repository uses these, run from that directory:

```sh
docker build . -t computer-use-demo:verify
docker rm -f cu-verify 2>/dev/null
docker run -d --name cu-verify \
  -e ANTHROPIC_API_KEY=$ANTHROPIC_API_KEY -e WIDTH=1024 -e HEIGHT=768 \
  -p 18501:8501 -p 18080:8080 -p 16080:6080 computer-use-demo:verify
```

The first line builds an image tagged `computer-use-demo:verify`. The second removes any earlier container called `cu-verify`. The third starts a detached container under that name, passes in `ANTHROPIC_API_KEY`, sets `WIDTH` to 1024 and `HEIGHT` to 768, and maps host ports 18501, 18080 and 16080 to container ports 8501, 8080 and 6080.